**`client.beta.files.list` and streaming download (Python)**

`client.beta.files.list` with `scope_id` set to a session ID lists that session's files on a self-hosted Claude Managed Agents server, where the Files API is in preview. For each entry whose `downloadable` is true, `client.beta.files.with_streaming_response.download` fetches the content and `stream_to_file` writes it. Both API calls take the two betas. Point the Python client at your server first.

```python
client = Anthropic()
session_id = os.environ["SESSION_ID"]
betas = ["managed-agents-2026-04-01", "self-hosted-files-2026-12-09"]

for file in client.beta.files.list(scope_id=session_id, betas=betas):
    if file.downloadable:
        with client.beta.files.with_streaming_response.download(
            file.id, betas=betas
        ) as content:
            content.stream_to_file(file.id)
        print(f"Saved {file.filename} as {file.id}")
```